A spinner that never stops is the top complaint about Marco's code editor plug-in, a Model Context Protocol (MCP) client. It appears after a server sends the user to a browser page and the plug-in waits for word that the step is done.

That browser step is URL mode elicitation, and the signal is `notifications/elicitation/complete`. According to SEP-1036, the proposal created 2025-07-22, clients MAY use this notification to automatically retry requests that received a URL elicitation required error, to update the user interface, or otherwise to continue an interaction. Delivery is not guaranteed, however, so clients must not wait for it indefinitely. If it never arrives, clients SHOULD provide a manual way for the user to continue.

Marco keeps the automatic reaction and adds a button that lets the user carry on by hand. SEP-1036 is a Final historical record, so the current MCP specification has the authoritative requirements.